# Architecture review transcript: is the EFS webhook enough?

A reviewer and a backend engineer discuss a service that tracks Enterprise Frontier Safeguards (EFS) status for the customers of their platform, which runs on Claude Platform.

**Reviewer:** You already subscribe to `user_profile.program_status_updated`. Why is there also a scheduled job?

**Engineer:** Some changes are silent. When we mark a customer and the status moves to `pending`, no event comes. The same goes for a decline of a profile that has no EFS approval, and for a profile being deleted. We also miss anything that happens before the endpoint is registered or while it's disabled, and any change whose last delivery retry fails. Those five need a scheduled check.

**Reviewer:** Could the job make one list call and compare?

**Engineer:** No. A list response has `programs.efs` set to `null`; in our Java service that's `Optional.empty()`. We retrieve each profile with `GET /v1/user_profiles/{id}`.

**Reviewer:** Then narrow it down with the timestamp.

**Engineer:** `updated_at`, or `updatedAt` in Java, isn't always touched by a status change, so it would hide customers we need to look at.

**Reviewer:** When events do arrive, can we count them as changes?

**Engineer:** We can't. A single change may bring several events with different top-level `id` values, and an event may come with nothing visibly different in `programs.efs`.

**Reviewer:** Suppose we see the approval. Is the customer fully set up at that moment?

**Engineer:** Usually within seconds. For a customer we marked, `data_retention_exemption`, `cmek`, `storage`, and `human_review_exemption` all normally reach `active` that fast, but it can take a few minutes. The service has to tolerate an approved profile whose four features haven't all turned `active` yet.